# Reference card: compaction on demand (Claude API, beta)

**Purpose.** Long conversations and agent tasks eventually press against the context window. Compaction keeps them inside it by replacing the older turns with a summary. Claude produces that summary on the server, which spares you from writing a summarizer.

**Status and standing.** Compaction on demand is in beta, as is its sibling, compaction at a token threshold, which the API starts when input tokens reach a trigger you set. On-demand is the recommended choice wherever it is available, and it handles more of the common use cases. Check that your platform supports it before building on it.

**What the request carries.**

| Item | Value |
| --- | --- |
| Beta header | `compact-2026-09-04` |
| Parameter | `compaction`, at the top level of the request |

The header is specific to the on-demand kind. Threshold compaction uses a beta header of its own, and a summarizer that runs in your code uses no header and no parameter.

**Loop variants.**

| Variant | What gets summarized | What the application does meanwhile |
| --- | --- | --- |
| Basic | The whole conversation | Waits |
| Keep recent turns | Only the older turns, while the latest stay word for word | Waits |
| Background | The whole conversation | Keeps working, then swaps the block in on arrival |
| Both options | Only the older turns | Keeps working, then swaps the block in on arrival |

The "block" is the compaction block that the API returns with the summary.

**Pick this kind when** the application must control when compaction occurs, can't pause while a summary is written, or has to keep recent turns together with their thinking.